Dmitri builds kiosk software for hotel lobbies and was adding a video call to the front desk. His build file knew nothing yet about the new libraries, and he needed to know which folder and which names to give it.

For a Zoom Video SDK project on Linux, the Qt5 dependencies guide in the partner-built Zoom plugin, in Anthropic's knowledge-work-plugins repository, shows what goes in CMakeLists.txt:

```cmake
# Link SDK libraries
link_directories(${CMAKE_SOURCE_DIR}/lib/zoom_video_sdk)

target_link_libraries(${PROJECT_NAME}
    videosdk
    Qt5Core Qt5Gui Qt5Network Qt5Qml Qt5Quick
)
```

The `link_directories` line points at `lib/zoom_video_sdk`, the directory into which the SDK's bundled Qt5 libraries were copied. The `target_link_libraries` call links `videosdk` together with the five required Qt5 libraries. Dmitri should have the bundled copies in that directory, because the Zoom SDK requires them and system Qt5 should not be installed.